A remote screen share that fails to subscribe or displays nothing in a Windows app built on the Zoom Video SDK may come from taking the canvas from the wrong object. The Zoom plugin's guide explains that the active share stream must be reached through the callback's `IZoomVideoSDKShareAction*`. The user object does not provide it, so this pattern is the error to look for:

```cpp
IZoomVideoSDKCanvas* shareCanvas = sharingUser->GetShareCanvas();
shareCanvas->subscribeWithView(hwnd, aspect);
```

Here `sharingUser` is an `IZoomVideoSDKUser*`, and the faulty call is its `GetShareCanvas()` method.